**Q: I already call the Messages API, so MCP tunnels are switched on for me too, right?**

That assumption skips a step. On Claude Platform, MCP tunnels are in research preview, and you have to request access to that preview before using them. An MCP tunnel gives Claude a path to a Model Context Protocol (MCP) server inside your private network, and the Claude Platform version serves apps and agents built with the Messages API or Managed Agents.

Check whether you need one before you ask. If your MCP server is already reachable from the internet, connect to it directly with the Messages API MCP connector or the Claude Managed Agents MCP connector.